**Q: I assumed transcript entries were always `user` or `assistant`, but the Compliance API gave me a third role for a remote session. Is that a bug?**

It is expected. Entries from the Claude Compliance API's Retrieve remote session messages endpoint (`GET /v1/compliance/apps/sessions/remote/{claude_remote_session_id}/messages`) have a `role` of `user`, `assistant` or `control`.

The `control` role marks a control event. Examples are a permission request, an answer to a permission request, or a request about a tool call on the user's own computer.

When you parse these entries, do not assume that the content is only the control event. A `control` entry can hold other blocks too, so go through each block in `content` and handle it by its own `type`.